Anthropic's article "Common workflow patterns for AI agents—and when to use them" (March 5, 2026) suggests three situations in which to consider an evaluator-optimizer workflow, where a generator agent revises its output based on an evaluator agent's feedback. The first is code generation with specific requirements, such as security standards, performance benchmarks or style guidelines. The second is professional communications where tone and precision matter. The third is any scenario where first-draft quality consistently falls short of requirements.